Whether old reasoning adds to a conversation's input size comes down to how much thinking history the Claude model retains. If it retains only the last turn, the API removes thinking blocks left by earlier assistant turns, so they go uncounted. If it retains every prior turn, those blocks are part of the input tokens. This rule applies to the estimate returned by the Claude API's token counting endpoint, the `messages/count_tokens` method, when the `messages` list contains earlier assistant thinking.